**How to pay down MVP technical debt with Claude Code and Claude**

Technical debt here means the shortcuts taken in a codebase built for speed and validation. Anthropic's Founder's Playbook accepts some of it as a reasonable price for velocity at the MVP (minimum viable product) stage, but warns that at the Launch stage the cost of fixing it rises the longer it is left alone. The prescribed remedy has three parts: a systematic architectural audit to locate structural weaknesses, targeted refactoring of the worst ones, and a meaningful expansion of test coverage so that the next round of features does not bring the same problems back.

The playbook lays out these steps:

1. **Audit.** Direct Claude Code to examine the MVP codebase and return a prioritized list of structural weaknesses, test coverage gaps and refactoring candidates.
2. **Triage and sequence.** Give the findings to Claude and ask it to order the work across sprints. It should separate what must be fixed before the next release, what can wait a sprint or proceed in parallel with feature development, and what counts as acceptable ongoing debt at the company's current stage.
3. **Document.** Record the architectural decisions made during the MVP stage, the ones that stayed in the founder's head for lack of time, in a `CLAUDE.md` file. Every future Claude Code session then begins from a shared understanding of how the system was designed and why.

The handoff from step 1 to step 2 is an instance of a wider pattern in the guide. All three forms of Claude are in full use at Launch, and each produces outputs that the other two take as inputs. Claude Code builds the product, Claude Cowork builds the company around it, and Claude helps operationalize the product and organizational knowledge. The playbook argues that this makes the ultra-lean startup model structurally possible.